**Activate request says another organization used the bucket**

The Admin API's activate request, like **Test setup** in the Claude Console, can report that another organization has used your Google Cloud Storage bucket. For Enterprise Frontier Safeguards customer-owned storage (beta), respond by deleting the storage destination, Anthropic's record of the bucket, known in the API as an External Storage. Repeat the create-and-test steps with a new bucket name and a new empty folder. The first Terraform apply's bucket, key, and roles stay where they are.